**Zero data retention and Claude prompt caching**

Prompt caching, the Claude API feature that resumes processing from cached prompt prefixes, is eligible for zero data retention (ZDR). Eligibility covers both forms: automatic caching, with a top-level `cache_control` field, and explicit breakpoints, with `cache_control` on individual blocks. Anthropic does not store the raw text of prompts or of Claude's responses. Exceptions arise when a model's own data retention requirements apply, or where storage is needed to comply with law or combat misuse.